Hundreds of recorded Claude API requests serve as test fixtures for a genealogy site that summarizes old census records. The site is moving its Claude traffic to a Google Cloud project, and its developer would like those request bodies to keep their shape.

Claude Models on Google Cloud (Anthropic managed) fits this goal. In this offering Anthropic operates the Claude API, and it exposes Claude API endpoints of the form `/v1/{endpoint}`. The request format is the same as the Claude API's: `model` is a field in the request body, and the version travels in the `anthropic-version` header.

The fixtures can therefore keep `model` in the body and the version in the header. The other offering, Claude Models on Google Cloud (Google managed), would require reshaping them, because it takes `model` in the URL and `anthropic_version` in the body.